In the Admin API, `workspace_restricted_developer` names the Claude Platform role that is otherwise called Workspace Limited Developer. The role's restrictions in the Claude Console serve a modest purpose: they help keep members from seeing session content by accident. They do not secure data. A member with this role who uses an API key or runs `ant auth login` has the same access as a Workspace Developer.